**All our AWS infrastructure lives outside `us-east-2`. A coworker says the Claude encryption key is required to be there. True?**

Your coworker is treating a recommendation as a rule. The AWS KMS key for customer-managed encryption keys (CMEK) on Claude Platform or Claude Enterprise can be created in any AWS commercial region. `us-east-2` is simply the region that gives the lowest latency.

You can therefore keep the key in the commercial region you already use, or choose `us-east-2` if latency is the priority. In the AWS KMS console, switch to the chosen region before clicking **Create key**. With the AWS CLI, pass it as `--region` to `aws kms create-key`.